Marisol, a first-year nursing student, uses AI tools most evenings but has no method for doing so. Some sessions help her, others waste an hour, and she can't say what made the difference. She wants a structured way to think about how she works with AI.

The AI Fluency Framework, taught in Claude Academy's AI Fluency for Students course, gives her that structure. It is also called the 4D Framework, after its four competencies: Delegation, Description, Discernment and Diligence. The four work together to create genuine AI Fluency, so Marisol should learn and apply them as a set. The course's lesson on the framework introduces each D in a video, and one of its stated goals is that learners can apply the 4D Framework to their own AI interactions.